**Q: Claude for Government admin key works on the Compliance API, 403 on the Analytics API. Why?**

That is what happens when the key reads only one of the two APIs. An admin API key limited to one of them gets a 403 error from the other. A key created with only **Compliance activity feed** works with the Compliance API and gets a 403 from the Analytics API. The reverse also holds: a key with only **Usage and cost reports** works with the Analytics API and gets a 403 from the Compliance API.

The selection under **This key can read** can't be changed after creation, so create a new key that includes **Usage and cost reports**. Selecting that option requires the **Analytics API** setting to be on.